The S&P Global connector in Claude for Financial Services gives Claude access to Capital IQ Financials, earnings call transcripts and more, covering essentially an entire research workflow. It is a Model Context Protocol (MCP) connector, so users ask for the data in natural language and receive responses with source citations. Access depends on having Claude for Financial Services and a valid license to connect to S&P Global.